A supervising attorney receives a finished contract grid and must decide how to divide the checking among two junior lawyers. She needs to know where the uncertain answers cluster.

The `tabular-review` skill in the `corporate-legal` plugin (Anthropic's `anthropics/claude-for-legal` repository) closes each run with a summary that gives her this. It reports the verification workload as per-column counts of three cell states: `not_present`, where the document was read and the clause is absent; `unclear`, where something is there but cannot be confidently classified; and `needs_review`, where a human must make the call. The summary also lists the flagged columns and says where the output files are. Its last element is a reminder that every cell is a lead, not a finding.